Planning a Zoom SDK upgrade takes four pieces of information. One is what runs in production now, and another is the version to reach, which is usually the changelog's latest stable release. The planner also needs the product and platform, such as Contact Center Web, Video SDK iOS or Meeting SDK Android, and the critical features in use, such as recording, chat, custom UI, raw data, token flow or live transcription. These are the required inputs of the SDK Upgrade Workflow in the partner-built Zoom plugin for Claude.